A low score for a Claude agent does not by itself show which layer fell short. The agent may have run out of a tight step budget, lacked a tool, lost context to a prompt template, or been stopped by retries that quit early, and each resembles weak capability. When feasible, change one layer at a time: keep the model constant and alter its surroundings, or keep the surroundings and swap the model. That comparison separates scaffold limitations from model limitations.